`set -a` is the shell setting that makes the `--env` output of Anthropic's `ant` CLI reach a child process. That output consists of bare `KEY=value` lines with no `export`, so auto-export has to be on while it is evaluated:

```sh
set -a; eval "$(ant auth print-credentials --env)"; set +a
python my_script.py
```

The Claude API SDK in the script picks up `ANTHROPIC_AUTH_TOKEN`. When the profile has a base URL, `ANTHROPIC_BASE_URL` is set too. The token is short-lived and is not refreshed automatically once it sits in the variable.